Eighteen times the original quarterly goal is where Q1 2026 ended for Delivery Hero's software delivery agent, according to Rodrigue Schäfer, the company's Vice President of Platform. The first target, 100 merged pull requests, was reached ahead of the February GA (general availability) launch, and the raised targets of 500 and then 1,000 were met as well. One quarter earlier, in Q4 2025, the team had shipped an MVP with just one merged pull request. The agent is Herogen.